"Uploaded patterns are erased after three days," reads the draft help text for a knitting-pattern checker. The developer wrote it after adding a three-day lifetime to each PDF that the Java backend uploads for Claude to review.

That sentence promises more than the setting does. In the Claude Files API, `expiresInSeconds` sets when a file expires, counted from the upload, and a message that references an expired file fails. Setting an expiry does not guarantee deletion. Before relying on it for data handling, a developer should read File expiration at `https://platform.claude.com/docs/en/build-with-claude/files.md`, and the help text should wait until that has been done.

The upload can stay as written, using `client.files()` with no beta header on Java SDK 2.56.0 or later:

```java
FileMetadata pattern = client.files().upload(
    FileUploadParams.builder()
        .file(Paths.get("/path/to/pattern.pdf"))
        .expiresInSeconds(259200L)  // 3 days
        .build());
```